A piano teacher writes a heartfelt ad about her training, her studio, her recitals and her approach to nervous beginners. It runs to several paragraphs, and she asks how much of it can stay.

According to the ad copy reference in the ad-manager skill of Anthropic's Small Business plugin, most of it has to go. The guideline is to keep body copy under 40 words on most placements. The stated reason is short: "People are scrolling." The limit applies to the ad's body and is framed for most placements rather than every one. Within those words, the skill's structure for local service ads asks Claude to say who the ad is for, name the actual problem, state a small next step and give one call to action. The teacher's longer story has to be cut to fit that space.